**Withdrawn or replaced: how the wait tool goes missing**

A conversation with Claude can lose the async wait tool partway through even though `tools` still lists it. One route is withdrawal by a `tool_removal` block. The other is replacement, where a `tool_addition` block defines a custom tool under the name `wait`. Each route has its own repair, and a history containing both changes needs both repairs. While either remains and `messages` hold a running or late result, the Messages API returns the 400 error `must leave the wait tool available after its last message`.